Replacing your message list with the `compaction` block and the last three messages is a threshold compaction pattern (beta, `compact_20260112` edit) on the Claude API that needs two extra checks per compaction with async tools. First, was a tool call still running at the block, with its latest `tool_result` showing `status: "running"`? Second, does one of the three messages contain a `tool_result` for a call made before them? On either yes, keep the list, append the response, and continue the request. In Python:

```python
messages.append({"role": "assistant", "content": response.content})
```